An outdoor-gear company is hiring a remote customer-support lead who lives in Montana, and its employment counsel assumes the standard US letter will do, including the line that either side may end employment without cause or notice. That arrangement is called employment-at-will, and the hiring-review skill in Anthropic's employment-legal plugin (repository anthropics/claude-for-legal) describes it as the default in most US states. It singles out Montana as an exception.

According to the skill, Montana is not at-will: the state's Wrongful Discharge from Employment Act requires cause for termination after probation. The point reaches this hire because Step 1 of the workflow looks at where the person works, not where headquarters is, and treats a remote worker's home state as governing. The plugin's output is a draft, so counsel verifies the Montana point before relying on it.